**A response's `content` is stored whole**

The `content` of a Claude Messages API response is a list of blocks, and it can include thinking blocks alongside `text` and `tool_use` blocks. An async tool loop, which answers slow calls as running and sends their results in later requests, should put each stored response's entire `content` into `messages`. The sample Python loop based on "Build an async tool loop" already does this, even though it doesn't set the `thinking` parameter.